# Worked Example: Reviewing Join Code for a Zoom Video SDK Windows App

A developer is writing a Windows app on the Zoom Video SDK that should display live captions, and she checks her draft against the samples reference in the Zoom plugin for Claude (`anthropics/knowledge-work-plugins` repository).

**Finding the matching sample.** The reference's "Advanced Features" group has five entries. `VSDK_TranscriptionAndTranslation` provides live captions, which is her case. The remaining four are `VSDK_ServiceQuality` for network quality statistics, `VSDK_MultiStreamVideo` for multiple video streams, `VSDK_PreviewCameraAndMicrophone` for device preview before join, and `VSDK_ShareScreenPreprocessorDemo` for custom share processing.

**Configuring it.** Like every sample, the captions sample uses `config.json`. She replaces the placeholder in `jwt` with her JWT token and reviews the three other fields, `session_name`, `password` and `user_name`.

**First problem in her draft: call order.** Her code joins the session and only afterward adds the delegate, the listener object that implements the SDK's callbacks:

```cpp
sdk->joinSession(context);
sdk->addListener(new MyDelegate());
```

The reference says always to register before joining, so she swaps the lines:

```cpp
sdk->addListener(new MyDelegate());
sdk->joinSession(context);
```

**Second problem: audio timing.** Her draft connects audio as part of the join. The samples' pattern is to connect in a callback instead. She turns the option off in the join configuration and starts audio through the audio helper inside `onSessionJoin()`:

```cpp
context.audioOption.connect = false;  // Join config

void onSessionJoin() override {
    sdk->getAudioHelper()->startAudio();  // Connect here
}
```